**Go SDK, beta client: how do I look up one Claude model versus getting the list of models?**

Use the two methods on `client.Beta.Models` in Anthropic's Go SDK (anthropic-sdk-go). For a single model, `Get` takes the model ID string and an `anthropic.BetaModelGetParams` query, calls GET /v1/models/{model_id}, and returns `*anthropic.BetaModelInfo`. For the list, `List` takes `anthropic.BetaModelListParams`, calls GET /v1/models, and returns `*pagination.Page[anthropic.BetaModelInfo]`.

```go
// query is an anthropic.BetaModelGetParams
info, err := client.Beta.Models.Get(ctx, modelID, query)

// params is an anthropic.BetaModelListParams
page, err := client.Beta.Models.List(ctx, params)
```

Both describe models with the same `anthropic.BetaModelInfo` type, and both return an error as their second value. `Get` requires its params argument even though it fetches only one model.